**We checked signatures when we first installed our Claude Enterprise MCP tunnel. Is that a one-time setup task?**

No, repeat it before every install and every upgrade. Anthropic's release workflow signs three artifacts for an MCP tunnel release: the Helm chart, the `tunnel-gateway` image (the proxy), and the `tunnel-client` image. Helm, Argo CD and Docker don't check those signatures, so a successful pull or sync tells you nothing about them. The check happens only when the operator runs it. Use cosign 3 or later against all three artifacts, with the digests published on the MCP tunnel releases page, and deploy only after all three verify.